Priya moved from QA into backend development last month. She uses Claude Code to build features, but she notices that she approves finished code without practicing any of the decisions herself.

Claude Code's built-in Learning output style fits her goal. An output style is a set of instructions that shapes every response in a session. Learning adds the same `Insight` blocks as the Explanatory style, which are short explanations of the choices behind the code, and it also asks the user to write part of the code. Routine implementation stays with Claude. Pieces that involve a real design decision, such as error handling, a data structure, or business logic with more than one valid approach, get a few lines left open for Priya.

She can turn it on in a settings file:

```json
{
  "outputStyle": "Learning"
}
```